**Q: How can I tell from Terraform whether an agent memory store has been archived? And can I bring it back afterwards?**

Check `archived_at`, a read-only String attribute of the `anthropic_beta_memory_store` resource in the Anthropic Terraform provider. It gives the time at which the memory store was archived, in RFC 3339 format. For a store that hasn't been archived, the value is `null`.

As for bringing it back, you can't: archiving a memory store can't be undone. A memory store is a named, workspace-scoped container for agent memories, and once it is archived it can't be attached to new sessions.